A newly promoted administrator at a staffing agency doesn't recognize one of the tokens on Claude's link to the candidate-scheduling server, and she drafts an incident report on that basis alone.

For an MCP tunnel in Claude Enterprise, "unknown" has a two-part meaning in the tunnel check. A certificate or token is unknown only when no cluster or host uses it and no Owner recognizes it. One person's unfamiliarity isn't enough.

She therefore asks two questions. Does any cluster or host that runs the tunnel stack use this token? Does any Owner recognize it? A yes to either means the item is accounted for. A no to both makes it unknown, and the agency then responds to a compromised MCP tunnel, which shuts the tunnel down and replaces it.